**Q: Medium confidence in Brand Voice guidelines: what qualifies?**

In the Brand Voice plugin (Tribe AI, for Claude Cowork), Medium confidence describes a section of generated brand guidelines that is reasonable but would benefit from more data or confirmation by the team. A section lands there by meeting at least 2 of these criteria: it has 1-2 corroborating sources; it was inferred from patterns rather than explicit instruction; minor inconsistencies were resolved by recency or authority; it is actionable but needed some interpretation; or it may have one unresolved conflict. The plugin illustrates this with a social media tone inferred from email templates and one Slack thread when no official social media guidelines exist.